**Does the GitHub identity token last for the whole job? I grab it once at the top and figured that was my only chance.**

Both assumptions are off. An OIDC identity token issued by GitHub, the JWT that Workload Identity Federation exchanges for a Claude API access token, expires about 5 minutes after GitHub issues it. The endpoint that produces those tokens lives longer: `ACTIONS_ID_TOKEN_REQUEST_URL` remains usable until the GitHub Actions job ends. A step that starts well into the run can therefore call that URL again and receive a new identity token. If your build spends 20 minutes compiling before its first Claude API request, fetch the token after the compile, since the one from the start of the job will have expired by then.